An integrator at a machine shop has read several tables of field definitions for defect records and still wants to see one record filled in from top to bottom. The NCR contract in the claude-for-manufacturing plugin, kept in the GitHub repository anthropics/claude-plugins-official at `plugins/claude-for-manufacturing/shared/contracts/ncr.md`, includes one. An NCR is a nonconformance report, the formal record that something did not meet its requirement. The worked example is an abbreviated NCR in YAML at contract version 4, and it shows one measurement, containment across all five locations, and a recurrence. It opens like this:

```yaml
contract_version: 4
ncr_ref: NCR-2026-0418
site: Fairview
part_number: PN-4471-B
```

The recurrence appears as `recurrence: recurrence_prior_capa_failed` with `prior_ncrs_found: 1`. The site, people, customer and part numbers are made-up sample data, so the integrator should copy the shape and supply real values.